A team whose application runs on an older Opus release may wonder whether it has to move right away. For Claude Opus 4.7 the model remains available, so it can still be called, yet Anthropic suggests thinking about a switch to the current Opus model, Claude Opus 5.6. This combination of continued availability and a recommended successor is what the status "Active (legacy)" describes for Claude Opus 4.7.